Next Token Prediction, knowledge, working memory, and steerability belong together as one set: they are the core properties of generative AI, four in total. A learner who wants a mental model of how AI is able to work with people meets this set in AI Capabilities and Limitations, a course on Claude Academy.